**Are there ready-made Prometheus alerts for a self-hosted Claude Code setup?**

*We just stood up our own runners for Claude Code cloud sessions. Do I have to write alerting from scratch?*

No. Sample Prometheus alert rules exist for Claude Code self-hosted environments, which are in public beta on Team and Enterprise plans. They come in two groups. `claude-code-self-hosted-runner` covers the runner, the process that executes cloud sessions on your hosts, with rules such as `ClaudeRunnerPollStale`. `claude-code-self-hosted-orchestrator` covers the optional autoscaling orchestrator, which starts runners as sessions queue, with rules such as `ClaudeOrchestratorDisconnected`. Both groups are meant as a starting point, so adjust the thresholds to suit your fleet size and your SLOs before relying on them.